After a late-night hotfix, Aidan finds a merged pull request whose approval check never passed. The policy file in his team's firmware repository hasn't been edited, so he can't see how the merge happened.

Claude Approvals reports who must approve a GitHub pull request, but its check blocks a merge only where GitHub requires it, and branch rules decide what merges. Two GitHub-side routes are worth examining. A GitHub repository admin can stop requiring the **Claude Approvals** check in the repository's own branch rules. Separately, anyone who can bypass every rule that requires the check can merge past it.

Aidan opens the repository's branch rules to confirm that the **Claude Approvals** check is still required. He then lists the repository admins and the accounts able to bypass all of the rules that require the check.